The full text of prompts, responses, and tool inputs and results from an on-device session in the Claude tab is written to disk by Claude Desktop on third-party (3P) while the session runs. If Claude reads or writes a file, that file's text is included, along with returned thinking text, permission decisions, the model, and token usage. Code sessions are the exception and produce no such log. The record is the session audit log, `audit.jsonl`, found in the session's working directory below `local-agent-mode-sessions/` in the application-data directory.